Which Claude API version does an application send when it goes through an SDK? The answer depends on release timing: whichever API version was current when that SDK major version came out. An application moving from `2023-06-01` to `2026-10-21` needs the first SDK major version that uses the newer one, for example version 3.0.0 for Java or version 1.0.0 for TypeScript. Setting a header by hand is the route for code that calls the API without an SDK; for SDK users, the deciding factor is the Anthropic SDK major version.